**How fast has Devin usage grown, and why?**

Walden Yan, Cognition's co-founder and CPO, gave an estimate in Cognition's Q&A with Anthropic when asked about accelerating enterprise usage of Devin: "I think our usage of Devin since late last year is up at least 7x." He credited two factors. One was new use cases such as debugging and security scanning. The other was greater long-horizon consistency, which he said means people can let these agents run for longer and trust them. The 7x figure is his estimate, stated as a minimum, as of that interview.